### Filtering a noisy event loop down to tool input

*Debugging a tool-calling request to the Claude API from Ruby. I only care about the arguments as they're generated. Which events do I keep?*

Keep the instances of `Anthropic::Streaming::InputJsonEvent`. With the Anthropic Ruby SDK, `stream.each` on a new stream created with `tools:` yields the raw events along with the SDK's helper events, so you need a class check to pick out the tool input fragments. Each fragment is in `event.partial_json`.

```ruby
stream = client.messages.stream(
  model: :"claude-opus-5-6",
  max_tokens: 64000,
  tools: tools,  # your tool definitions
  messages: [{ role: "user", content: "Look up order 1042" }]
)

stream.each do |event|
  print(event.partial_json) if event.is_a?(Anthropic::Streaming::InputJsonEvent)
end
```

Run this loop on a new stream rather than one you have already read.